A nonprofit is moving its volunteer portal to a new domain. Hannah, who maintains the site, has to review the addresses registered in Stytch, add one for the new domain, correct one with a typo, and remove the old one.

Those addresses are Redirect URLs, and the Stytch MCP Server manages them with four tools. The server is provided by the Stytch plugin in the Claude marketplace and lets AI assistants programmatically manage a Stytch Project. The four tools are:

```
createRedirectURL
getAllRedirectURLs
updateRedirectURL
deleteRedirectURL
```

Each of Hannah's chores matches one tool. The review uses `getAllRedirectURLs`, the new address uses `createRedirectURL`, the typo is fixed with `updateRedirectURL`, and the retired address is removed with `deleteRedirectURL`.